# Recipe: one parser for old and new Claude telemetry destination responses

**Situation.** Several internal tools call the Claude telemetry destinations API, which manages the OTLP endpoints that receive OpenTelemetry spans from the Claude API. Some tools still send `anthropic-beta: telemetry-destinations-2026-08-11` and some don't, yet a shared Python module reads all of their JSON responses.

**What decides the shape.** The header does. With it, requests keep working and return the beta's field names, and that includes SDK and CLI versions released during the beta. Upgraded SDK and CLI versions omit the header even in the methods that remain under `beta`, so they return only the new names.

**The differences.** Without the header, `last_error`, `last_success_at` and `last_error_at` are found under `delivery_health.traces` rather than directly under `delivery_health`. A delete response names the removed destination in `telemetry_destination_id` where the beta used `id`.

```python
def health_fields(destination: dict) -> dict:
    health = destination.get("delivery_health") or {}
    health = health.get("traces", health) or {}
    return {
        key: health.get(key)
        for key in ("last_error", "last_success_at", "last_error_at")
    }


def deleted_id(response: dict) -> str:
    if "telemetry_destination_id" in response:
        return response["telemetry_destination_id"]
    return response["id"]
```

`health_fields` prefers the `traces` level and falls back to the beta layout. `deleted_id` applies only to delete responses.

**Finishing the migration.** Remove the header from raw HTTP callers. Upgrade the SDK and CLI callers and move their calls out of `beta`. The fallbacks can then be deleted.